Priya had just joined a small manufacturing company as a staff accountant and booked the same monthly entries each close. One month the amount was far larger than usual, and she wondered whether it now had to go to someone more senior than her accounting manager.

The journal-entry-prep skill, part of the Finance & Accounting plugin in Anthropic's knowledge-work-plugins GitHub repository, offers a typical approval matrix, a table pairing entry types with approvers. In it, standard recurring entries go to the accounting manager at any amount, so size alone does not escalate them. The skill adds that thresholds should be set based on each organization's materiality and risk tolerance, so Priya should check her company's own matrix. It also states that it does not provide financial advice and that qualified financial professionals should review all entries before posting.